Tomás opened a fresh notebook to follow a chatbot example that searches news stored in MongoDB. His imports kept failing, and he was installing packages one at a time as each error appeared.

The Claude Cookbook tutorial "How to build a RAG system using Claude and MongoDB" (March 6, 2024), a Python notebook for a retrieval-augmented chatbot, installs its libraries with a single cell in its first step:

```
%pip install pymongo datasets pandas anthropic voyageai
```

That line brings in five packages. `pymongo` talks to a MongoDB database, `datasets` comes from the Hugging Face ecosystem, `pandas` handles data manipulation and analysis, `anthropic` is Anthropic's official Python library for the Claude family of models, and `voyageai` is the official Python client for VoyageAI's embedding models. Tomás can run this cell at the top of his notebook before any of the data loading code.